For as long as 1 hour after a customer-managed encryption key stops working, Claude Messages API requests in its workspaces can still succeed. A successful test therefore has two possible meanings: the key works, or it broke less than an hour ago. Resend the test one hour after organization webhooks (beta) deliver `external_key.failed`. Once you've made a fix, run `POST /v1/organizations/external_keys/{external_key_id}/validate` and the workspace tests again yourself, because `external_key.recovered` might not come.